The Wealthbox connector for Claude works with the custom objects and custom fields specific to a firm, so data a firm has structured its own way in the Wealthbox CRM is within reach. It also adds comments and tags to keep records organized, links related contacts together, and looks up users, teams and workspaces across the organization. The connector is listed in the Claude marketplace.